**`$/run` dropped to $1.40 in round 2 of the example, yet `spend` went up to 12.90. Typo?**

No, the columns measure different things. In the status table of a Claude eval hill-climb, `$/run` is the per-run cost of that round's variant, so it falls when a change makes the app cheaper. `spend` is the accumulated amount so far.

| round | $/run | spend |
|---|---|---|
| 0 | $2.60 | 2.60 |
| 1 | $2.97 | 9.70 |
| 2 | $1.40 | 12.90 |

Both come from `cost_usd`. Adding up `$/run` doesn't reproduce `spend` in this example. For budget tracking, cumulative spend is `sum(cost_usd)` over every `vN/results.jsonl` plus the billed `usage` of failed attempts in each variant's `errors.jsonl`.